**Spec card with commentary: Claude Managed Agents at a glance**

| Item | Value |
| --- | --- |
| Release status | Beta |
| Beta header | `managed-agents-2026-04-01` |
| Platforms (all beta) | Claude API; Claude Platform on AWS; Claude Models on Google Cloud (Anthropic managed) |
| Cloud sandbox operating system | Ubuntu 24.04 LTS |
| Cloud sandbox architecture | x86_64 (amd64) |
| Cloud sandbox memory | Up to 8 GB |
| Cloud sandbox disk | Up to 10 GB |
| Network mode | `unrestricted` or `limited` |
| Zero data retention (ZDR) | Not eligible, with one exception |

**Reading the model coverage.** Support reaches across five families. Examples are `claude-fable-5-2` (Fable), `claude-mythos-5-2` (Mythos), `claude-opus-5-6` (Opus), `claude-sonnet-5-6` (Sonnet), and both `claude-haiku-5-5` and `claude-haiku-4-5-20251001` (Haiku).

**Reading the machine rows.** A cloud sandbox is the isolated container that Anthropic hosts for a `cloud` environment. The operating system, architecture, memory and disk rows describe that container alone. They make no statement about a self-hosted sandbox, which runs on your infrastructure. The memory and disk figures are upper bounds, so a 15 GB dataset does not fit on a cloud sandbox's disk in one piece.

**Reading the network row.** The mode is set on each environment, so two environments can have different modes.

**Reading the retention row.** The exception to ZDR ineligibility is self-hosted Managed Agents under Legacy ZDR. Sessions are stateful resources, and a session's transcript persists until you delete it.